**Could turning on Code Mode in Claude Code send secrets to our OpenTelemetry backend? I assumed we'd only log what Claude typed itself.**

It can, depending on your settings. In Code Mode, an experimental feature, Claude writes JavaScript that makes tool calls, and that code can use one result in the next call. So it might read a value, such as a token stored in a file, and hand it to another call. Your backend gets `tool_decision` and `tool_result` events for those calls from code. If it shouldn't receive such values, leave the `OTEL_LOG_TOOL_DETAILS` environment variable unset. To check which events came from code, filter on `tool_use_id` values that start with `repl_` or `toolu_cc_`.